# How computer use works in the Messages API

Many companies depend on at least one desktop application that has no API. Ordinary tools cannot help with such a program, because a tool needs something to call and the application offers only windows and buttons. Computer use closes that gap. It lets Claude operate the software as a person would: Claude studies screenshots and decides what to click and which text to type.

## Who touches the desktop

Through the API, Claude has no connection to the desktop. Its entire output is a response that contains tool calls. The developer's program, the one that calls the Messages API, performs each requested action on the desktop and returns the result.

## The loop

1. Claude requests a screenshot.
2. The program captures one and sends it back as an image.
3. Claude examines the image and sends the next action, for example a click at given coordinates or a piece of text to type.
4. The program carries out that action, and the cycle continues until the task is finished.

This is the same tool loop used for any other tool. The one difference is that some of the tool results are screenshots.

## What the loop costs

Screenshots are not discarded after Claude reads them. Each one remains in the conversation, so every step costs more than the step before it. For that reason, a direct interface takes priority whenever the software has one: an API, a command line, or an MCP server, which is a service that offers its functions to Claude as tools. Computer use is meant for software that has none of the three.